Someone who holds the Developer, Billing or Admin role in the API Console can check their organization's Claude Code usage from the Console itself. The path has two steps: sign in to the Claude Console at platform.claude.com, then open platform.claude.com/claude-code, which is the Claude Code page. That page is where Console users find Claude Code usage analytics.